# How Slash Commands Grew in Claude Code 0.2.21 to 0.2.37

A slash command is a command whose name begins with `/`, typed inside Claude Code, Anthropic's agentic coding tool. Between 0.2.21 and 0.2.37 these commands became easier to match, more numerous and open to definition by users.

Matching came first. The changelog lists "Fuzzy matching for /commands" under 0.2.21, and it lists fuzzy matching for slash commands again under 0.2.26. That second release also brought the `/approved-tools` command for managing tool permissions, along with a word-level diff display meant to improve code readability.

With 0.2.31, users could define commands of their own. Markdown files placed in `.claude/commands/` directories appeared as custom slash commands, and their purpose was to insert prompts into the conversation.

Built-in commands kept arriving afterwards. In 0.2.34, Vim bindings for text input could be turned on with `/vim`, or alternatively through `/config`. In 0.2.37, `/release-notes` let users view release notes at any time.

The 0.2.37 release also changed a pair of commands that do not begin with a slash. The `claude config add/remove` commands began accepting multiple values, which could be separated by commas or by spaces. That change has a limited history: Claude Code 1.0.7 deprecated the `claude config` commands in favor of editing `settings.json`.